**Does the citations feature pick better quotes than a prompt does?**

*Honest question from someone who has tuned a "cite your sources" prompt for ages: is the Claude API's citations option just nicer formatting, or are the quotes themselves better?*

Quote quality improves too, according to Anthropic's evaluations. In those evaluations, the citations feature is significantly more likely to cite the most relevant quotes from documents than approaches that rely purely on prompting. Relevance is a separate benefit from the feature's other two advantages, which are guaranteed valid pointers to your documents and a `cited_text` field (the quoted passage) that doesn't count toward output tokens. To compare it with your prompt, send the same material as `document` blocks with `citations.enabled=true` on each one.